**A closed block can still hold unparseable input**

Receiving every fragment of a Claude tool call does not ensure that the joined text parses. When a tool sets `eager_input_streaming` to `true`, the Claude API forwards its input as it is generated and performs no JSON validation, so the client can end up with partial or invalid JSON. The parse at `content_block_stop` therefore needs error handling around it. In Python, the guard is a `try` block that catches `json.JSONDecodeError`, shown here on the accumulated string `input_json`.

```python
import json

try:
    tool_input = json.loads(input_json)
except json.JSONDecodeError:
    print("Could not parse:", input_json)
```